A finance analyst wants to know how much of each employee's Claude work was done under a tag. His quarter-long query returns nothing but nulls in that column.

The value is `claude_apps_tagged_request_count` in `GET /v1/organizations/analytics/users`, which needs a Claude Enterprise plan and an API key with the `read:analytics` scope. It counts a user's requests to Claude models that ran under a tag, across all products. Requests inside a project count when the project is tagged; other requests count when their chat or session is tagged.

His nulls come from the window: the field is null for ranges over 31 days. It is also null when tags aren't available to the organization, when rows are grouped, when the request filters by `rbac_group_id` or `project_id`, or when the counts can't be read. He queries month by month, remembering that a recent day's count can still grow.